**When the newsletter lands in spam**

A volunteer who runs communications for a community theater keeps hearing that the season announcement went to patrons' junk folders. Her web host mentioned three abbreviations, SPF, DKIM and DMARC, and she does not know whether the theater's setup is in order.

Her problem is one of deliverability, meaning whether sent email reaches the inbox. The Email Marketing Skills - Automations.app plugin, which Poptin publishes in the Claude marketplace, audits email deliverability, and its listing names SPF, DKIM and DMARC as part of that audit. Those are the same three items her host raised, so a deliverability audit is the part of the plugin she would ask for. The audit comes in the same set of 21 skills that plan campaigns, automations, segments and signup flows, so she does not need a different plugin to plan the next announcement.